**What can I honestly put in the report if our Claude latency study never gets its closing re-run? The budget clearly won't stretch that far.**

Report directions with rough sizes. In a measured latency search on a Claude API workload, the final re-run is a fresh pass over the chosen results, and it supplies the numbers normally reported. Without it, you can say which way each change seems to move the wait and roughly how much.

Since you already know the budget falls short, state that limitation at the start instead of revealing it at the end. In the report, separate the directions that are solid from those that are only hints, and give what it would cost to settle each one.